Seeing which eval cases got better or worse across a hillclimb, where variants of a Claude app are tried round after round, calls for every variant's score on the same line. Increases and drops are flagged, and the rows can be sorted or collected under each case's first tag, `tags[0]`, with a group mean. This one-row-per-case view is the per-case table of a custom results page built beyond `report.html`.